**How many `defer_loading` flags does it take to put the stock browser toolset behind tool search? Python, if it matters.**

It takes 27. On Claude's browser use tool (`browser_toolset_20260801`), `defer_loading` lives in each member's value in `configs`, defaults to `false`, and must resolve identically on all enabled members. With the four optional members left disabled, the flag goes on each default member:

```python
members = [
    "navigate", "screenshot", "zoom", "left_click", "right_click",
    "middle_click", "double_click", "triple_click", "hover",
    "left_click_drag", "left_mouse_down", "left_mouse_up", "mouse_move",
    "scroll", "scroll_to", "type", "key", "hold_key", "wait",
    "read_page", "find", "get_page_text", "form_input",
    "new_tab", "list_tabs", "switch_tab", "close_tab",
]
tool = {
    "type": "browser_toolset_20260801",
    "configs": {m: {"defer_loading": True} for m in members},
}
```

If you later enable an optional member such as `read_console`, give it the same value.